# Troubleshooting: The Default Workspace Looks Missing or Behaves Differently

Each Claude Platform organization has a default workspace alongside any workspaces that it creates to organize API usage. Several of its behaviors surprise people who automate administration.

**List Workspaces doesn't return it.**
The endpoint leaves the default workspace out unless asked. Pass `include_default=true` and it appears in the results.

**An API response names a workspace ID that isn't in my list.**
The default workspace has a real ID with the `wrkspc_` prefix, in the same form as `wrkspc_01JwQvzr7rXLA5AGx3HKfFUJ`. API responses for that workspace carry the ID in the `anthropic-workspace-id` response header. If your list was built without `include_default=true`, the unfamiliar ID may be the default workspace's. Get Workspace accepts it, so you can look it up. The same ID shows up in the `scope` field of any Developer API key scoped to the default workspace.

**Update Workspace refused my change.**
Check whether the request set a new name. Update Workspace accepts the default workspace's ID but rejects a new name for it. The default workspace cannot be renamed, and it cannot be archived or deleted either.

**I can't find its members.**
There is no member list to find. Access to the default workspace follows each member's organization role.

**My usage report has `null` where a workspace ID should be.**
Reports from the legacy Usage and Cost API show `null` as the `workspace_id` of the default workspace. The Usage and Cost Analytics API handles it differently and reports the default workspace's usage and cost under its `wrkspc_` ID. A job that matches rows from both APIs has to account for the two representations.